**Q: Converting a Python script to `asyncio`, and I like opening resources with `async with`. Does Claude's client fit that pattern, and what does it use for HTTP underneath?**

It fits. The Anthropic Python SDK's async client is `anthropic.AsyncAnthropic()`, and you can either create it directly or open it as an async context manager:

```python
import anthropic
from anthropic import AsyncAnthropic

# Direct construction
async_client = anthropic.AsyncAnthropic()

# As an async context manager
async def main():
    async with AsyncAnthropic() as client:
        ...
```

The default HTTP backend is httpx2, the library that the `anthropic` package has been built on since version 1.0. For high-concurrency workloads, an aiohttp backend is available as an alternative: install `anthropic[aiohttp]` and pass `http_client=DefaultAioHttpClient()` to `AsyncAnthropic`.